To avoid relying on a single brittle operation over an entire PDF, a document can be approached in parts: read a bounded set of pages, search the text and get snippets marked with page numbers, or render one page or one region. The tools `read_pdf_pages`, `search_pdf_text`, `render_pdf_page` and `render_pdf_region` match those four approaches. They are part of PDF Tools, the PDF plugin listed in the Claude marketplace.